`listTools()`, `mcpTools()` and `toolRunner()` together make up a complete Model Context Protocol (MCP) tool run in the Anthropic TypeScript SDK. The first asks a connected MCP client (`mcpClient`) for the server's tools. The second, a beta helper from `@anthropic-ai/sdk/helpers/beta/mcp`, converts them to Claude API types. The third is a beta method that routes the model's inputs to the right tool and passes each result back.

```typescript
const { tools } = await mcpClient.listTools();
const finalMessage = await anthropic.beta.messages.toolRunner({
  model: "claude-opus-5-6",
  max_tokens: 1024,
  messages: [{ role: "user", content: "Use the available tools" }],
  tools: mcpTools(tools, mcpClient)
});
console.log(finalMessage.content);
```